**A customer swears they never pressed decline, yet our logs show `error=access_denied` from Claude. Who's wrong?**

Possibly nobody. A Sign in with Claude callback carries `access_denied` in two situations: the user declined, or the user can't approve the request. Your customer may be in the second group, and the error value alone doesn't separate the two. Handle both the same way. After `state` and `iss` pass their checks, treat any `error` parameter as the end of that attempt, and tell the user only that the sign-in didn't complete. A message such as "you declined" would be false for people who couldn't approve. The feature is a Beta Service, so parameters and behavior can change.